A fitness-studio software company's developer reads the bucket policy for its Claude-based coaching assistant and pauses at two entries: one that denies everything under a condition, and one that lets an AWS service write files. He wants to know how far each reaches.

Both come from the Terraform setup file for an Enterprise Frontier Safeguards (EFS) customer-held Amazon S3 bucket on Claude Platform. `RequireTls` denies `s3:*` to every principal, on the bucket and all its objects, whenever `aws:SecureTransport` is `false`, so any tool he connects must use TLS.

`S3DeliversInventoryReports` allows `s3.amazonaws.com` one action, `s3:PutObject`, under `inventory/` and `safeguards-data/inventory/`. It applies only when `aws:SourceAccount` is the bucket's own account, `aws:SourceArn` is this bucket, and `s3:x-amz-acl` is `bucket-owner-full-control`. This grant is how S3 delivers the bucket's inventory reports.